`Status`, `Read` and `Confirmed at` are columns in the machine rows of the floor layout in Anthropic's claude-for-manufacturing plugin. `Status` is `confirmed`, `proposed` or `unmapped`, and only `confirmed` draws figures. A row's `Read` is `clear` or `unsure`, and an `unsure` label is never `confirmed`. `Confirmed at` is the day of the person's yes for `confirmed` rows and `-` otherwise, as in this unmapped row:

```
| Bar saw | - | - | 0.77,0.64,0.16,0.22 | Cell D | clear | unmapped | - |
```